**Q: Can I check whether an MCP tool has a UI widget, and what its security settings are, without actually running the tool?**

Use the MCP Inspector CLI with `--app-info`. A tool that carries a UI widget is an MCP App, and this command probes its security posture:

```bash
mcp-inspector --cli --transport http --server-url https://example.com/mcp \
  --method tools/call --tool-name <tool> --app-info --advertise-apps
```

Although the method is `tools/call`, the tool is never called. The command prints one JSON line on stdout. It exits `0` if the tool has an app and `2` if it doesn't, so an `&&` chain short-circuits on a tool with no app. `--advertise-apps` makes the CLI claim MCP Apps support, which some servers require before they show their app tools.